Inference hooks checks tool calls as well as prompts. In this Claude Enterprise feature, which Anthropic released in beta on August 5, 2026, the same allow-or-deny check by the organization's security server runs whenever Claude calls a tool. The tool's response is checked before it is sent back to the model. Tools connected through MCP, skills and plugins are included.